**Telling a crash from a clean finish in `post-session`**

*How does my hook know how a Claude Code self-hosted session ended? And should I handle another runner taking it?*

Check `CLAUDE_RUNNER_EXIT_REASON`, which the runner sets for the `post-session` lifecycle hook. It holds one of four values:

- `completed`: the Claude Code process exited normally, or exited by itself after the session was archived or deleted.
- `failed`: the process crashed, or setup failed after it started.
- `interrupted`: the session was stopped or taken off this runner.
- `abandoned`: reserved for a session another runner claimed.

The hook doesn't currently fire in that last case, so you won't see `abandoned` today. Self-hosted environments are in public beta on Team and Enterprise plans.